`model.inference_geo` is a field on a Claude Managed Agents agent definition (beta, header `managed-agents-2026-04-01`) that pins the geography serving that agent's model requests. The platform validates it against the workspace's residency policy and enforces it on every turn a session serves. Because the setting belongs to the agent itself, the data residency guarantee travels with the agent rather than sitting in a proxy or a runbook outside the system that enforces it.

```python
model={"id": "claude-sonnet-5-5", "inference_geo": "us"}
```